**Q: I assumed Claude Tag was basically a personal assistant for my own to-do list that happens to sit in Slack. Is that the idea?**

That misses its purpose. Claude Tag is meant for work that belongs to the team. The pattern has three parts: someone tags Claude in Slack, the delegation happens in the open, and everyone stays in the loop. So when you are weighing whether Claude Tag suits a task, ask whether the work is shared and whether your colleagues should be able to follow it. A task that several people on the team care about is the kind Claude Tag is aimed at, because delegating it openly in Slack keeps those people informed.